**Responsibility chart for a team adopting Claude Managed Agents**

Several parts of a Claude Managed Agents deployment cross team lines. The chart below shows one possible assignment. The role names are illustrative, while the work items come from the platform's features.

| Work item | Suggested owner |
| --- | --- |
| Moving code from earlier APIs or preview shapes to GA | Application lead |
| Declaring MCP servers on agents | Agent developer |
| Vault create, credential add/rotate, OAuth refresh, archive | Credentials owner |
| `allowed_domains` / `blocked_domains` rules | Agent developer |
| `allowed_hosts` and Console web settings | Organization administrator |
| Webhook endpoint and HMAC signature verification | Backend developer |
| Self-hosted sandbox security | Infrastructure team |

The first row exists because Claude Managed Agents has a GA version with migration paths leading to it.

MCP work is split in two because the platform splits it. A server is declared on the agent, and its credentials are injected from a vault at the session.

Two owners share web access. The domain rules restrict web search and fetch, can produce validation errors, and have documented behavior when changed mid-session. In the same session, `allowed_hosts` and the organization's Console web settings apply as well, so the two owners need to coordinate.

The webhook owner registers the endpoint and learns the supported event types and delivery semantics. That person also supports the infrastructure team if it adopts webhook-driven wake for a self-hosted sandbox.

The last row cannot be handed to Anthropic. A sandbox declared with `config: {type: self_hosted}` uses `ANTHROPIC_ENVIRONMENT_KEY`, and the customer owns its hardening, egress, key custody and trust boundaries. Some things Anthropic cannot do for such a sandbox.